**Why review strips some declared link targets**

During review of a Claude Connectors Directory submission, any declared link target that belongs to someone other than the submitting organization is removed. A domain run by a third party doesn't qualify, and a URI scheme registered to another publisher's app doesn't either. An author therefore includes only the organization's own origins and schemes when filling in the connector's allowed link URIs.